Priya, a data engineer, picks yesterday's conversation from a list of sessions saved on her team's build server and types a follow-up. Instead of a reply, she gets an error card titled `Something went wrong`, which gives her help desk nothing to look up.

She is using `/resume` in a Claude Desktop SSH remote session, which continues a saved Claude Code session on the host. When the selected session fails to resume, a failure at the first message can appear on the card `Couldn't start Claude Code on <host>`, with the host's name filled in. If the card is titled `Something went wrong` instead, the user should try again to see the reason. Once Priya has a specific message, such as `A check on the host didn't finish.`, the help desk can match it to a cause and a fix. Earlier versions of Claude Desktop can word a message differently.